The test-writing helper in Rafael's Claude Code plugin starts up when he expects it to. As a QA lead, he now wants to know whether the instructions he wrote for it are complete.

Those instructions are the agent's system prompt, the Markdown body of its file. The agent-development skill in the plugin-dev toolkit treats testing the system prompt as separate from testing whether the agent triggers, and recommends five steps to ensure the prompt is complete:

1. Give the agent a typical task.
2. Check that it follows the process steps.
3. Verify that the output format is correct.
4. Test the edge cases mentioned in the prompt.
5. Confirm that the quality standards are met.

Steps two through five correspond to parts of the skill's prompt template: "Analysis Process," "Output Format," "Edge Cases" and "Quality Standards." Rafael assigns a routine task and compares the result with his own prompt, heading by heading.